**Will `DisableKey` switch off my key in AWS KMS?**

*Bit nervous about this one. If I give a teammate `aws-external-anthropic:DisableKey` on Claude Platform on AWS, can they use it to disable our actual KMS key?*

That action cannot do it. `RegisterKey`, `GetKey`, `ListKeys`, `UpdateKey`, and `DisableKey` operate on your organization's customer-managed encryption key (CMEK) registrations. A registration is the record that a given AWS KMS key ARN is registered with the platform. None of the five creates, modifies, or disables a key inside AWS KMS.

What `DisableKey` does is remove a registration, through `DELETE /v1/organizations/external_keys/{id}`. The request is rejected for as long as any workspace still uses that key, so your teammate can remove only registrations that no workspace depends on.